**Mixing finished and running results in one message**

A single user message sent to the Claude API can hold a final result for one tool call next to a still-running result for another:

```json
{
  "role": "user",
  "content": [
    {
      "type": "tool_result",
      "tool_use_id": "toolu_01",
      "content": "Started job 12. The tests are still running.",
      "status": "running"
    },
    {
      "type": "tool_result",
      "tool_use_id": "toolu_02",
      "content": "The package has 14 files.",
      "status": "completed"
    }
  ]
}
```

Both results answer one Claude response that contained two calls. The first call is async, so its outcome arrives in a later result. Making it async requires a custom tool defined in the request, a model with async tool support, and a declared `wait` tool entry. The feature behind multi-call responses like this one, where async and ordinary calls can appear together, is called parallel tool use.